Which commit did a plugin marketplace's synchronization last read from its Git repository? The Anthropic Terraform provider reports it even when the content of that commit was not accepted, so `sync_status` should be read alongside it. Attempts that end in `failed_transient` or `failed_auth` do not alter the value. Null appears before any attempt has read the repository and on marketplaces that are not synchronized from one. The attribute is `last_sync_read_sha`, found on each item of the `anthropic_beta_plugin_marketplaces` data source.